**My sandboxed commands in Claude Code should just be refused when they reach for a host I haven't approved. I believe there's a setting that does this without asking me each time. Am I right?**

You are. The setting is `sandbox.network.strictAllowlist`, added in Claude Code 2.1.219. It makes Claude Code deny any host that is not on the allowlist when a sandboxed command tries to reach it, and the denial happens without a prompt. It applies to sandboxed commands specifically, so look for it on version 2.1.219 or later.